Priya, a lab coordinator at a university, has put off reviewing how her group works with Claude. She completed the "Introduction to Claude Tag" course on Claude Academy during a busy term, tried only some of what it suggested, and feels she should catch up on the rest before assessing anything.

She can do the review now. The team-habits checklist in that course asks her to pick a channel and tick the habits that she and her team already practice with Claude there. It is fine not to have gotten to everything. Priya thinks of the equipment-booking channel, ticks what the group really does today, and answers "no" for the rest. Each of those "no" answers shows her one thing to try and the lesson that covers it.